**Q: My Claude Code mod reloads on code changes in the terminal, but not in a non-interactive session. I load it with `--plugin-dir`. Bug?**

That is the default behavior, which depends on where the mod is loaded from. Mods in skills directories reload in sessions that take more than one prompt, non-interactive sessions included. Mods in `--plugin-dir` directories reload only in interactive terminal sessions.

`CLAUDE_CODE_PLUGIN_DIR_WATCH` controls whether a mod reloads when its code changes. Set it to `1` so that `--plugin-dir` mods reload as skills-directory mods do:

```bash
export CLAUDE_CODE_PLUGIN_DIR_WATCH=1
```

Setting it to `0` turns reloading off everywhere, for both kinds of directory. The variable requires Claude Code v2.1.287 or later.